The Cox and Accenture go-to-market agent, in pilot as of June 29, 2026, works within guardrails around brand, action, profitability, and spend. Katherine Mohrig, who leads the Cox Communications engagement at Accenture, gave an example in Anthropic's case study: "You can't spend $10,000 on Amazon ads to acquire this customer who will spend $1,000 total." She added that the agent can choose to place an ad if it believes that will further its goals, and it will generate content for that ad.